**Getting the EFS eligibility list**

The eligibility list for Enterprise Frontier Safeguards (EFS) is downloaded with the API, and the Claude Console offers no download for it. A platform that offers EFS to its customers but can't use the API can ask its Anthropic account team for the list and for each new version. The account team sends each one as a CSV file along with that version's ID.